Each month, the operations manager of a print shop needs the same report with fresh numbers. When a colleague used to assemble it cell by cell, it took a long time, and the layout drifted a little from one month to the next.

The output template of the report-builder skill, part of Anthropic's small-business plugin in the anthropics/knowledge-work-plugins GitHub repository, tells Claude to build the report's XLSX workbook with a script rather than assembling cells by hand. It gives two reasons: a script is faster, and it reruns identically the next month. The workbook in question is the spreadsheet that accompanies the chat summary, with a Summary tab, one tab per metric group and a Raw data tab. For the manager, the identical rerun is the part that addresses the drifting layout.